**Building a per-session sandbox image: what memory needs from it**

While defining a sandbox for each self-hosted session in Claude Managed Agents (beta), you might plan to bind-mount the memory directories to the host so that memories outlive the sandbox. You can drop that mount. Put the effort into the image, where `/mnt/memory` has to be writable so that the worker can create store directories in it. Persistence comes from elsewhere: the worker syncs the agent's changes back, and the durable version of each memory is kept in the memory store.